When pay-per-click (PPC) work is handed over, in an agency setting or in-house, permission, ownership, quality controls and decision history are the items that one Automations.app skill puts into the handoff. The skill ships in the PPC & Paid Media Skills plugin on the Claude marketplace, where the listing calls it `ppc-agency-handoff`.